A new hire on a grocery-delivery support bot has been keeping a spreadsheet of which company buckets are connected to Claude, updating it by asking teammates.

The Claude Console already tracks this for customer-owned storage in Enterprise Frontier Safeguards (EFS, beta), for both Amazon S3 and Google Cloud Storage. He opens the Data retention page at https://platform.claude.com/data-controls/retention, selects **Organization** at the top, and reads the **Storage destinations** list. Every bucket carries one of six statuses:

- **Needs setup**: **Test setup** hasn't passed.
- **Ready**: the test passed, and no workspace uses the bucket.
- **Active**: a workspace is set to use it.
- **Failed last check**: the latest check didn't pass.
- **Draining**: a workspace used it once, and none does now.
- **Deleting**: Anthropic is finishing a delete, so the destination is unusable.